**The quarterly update of an MCP working group**

The quarterly update is the regular report that every working group in the Model Context Protocol (MCP) project publishes. A working group is a team formed to build a concrete solution, and it makes binding decisions within its scope. Each one posts its update four times a year, at the end of January, April, July and October. The update takes the form of a document in the group's own GitHub Discussions category.